In a traditional pipeline, anything needing judgment waits for a person: working out why the build broke, triaging a flaky test, writing the changelog. The scripts themselves are deterministic, and deployment and rollback are runbooks a human follows under pressure. To change that, Louis Claxton's August 21, 2026 guide for Anthropic proposes putting Claude Code in the pipeline as a non-interactive step, sandboxing long-running agents, offering deployment through MCP integrations, and rehearsing rollback paths in advance. This is the CI/CD integration and deployment play in Stage 5: Deploy of "The AI-native SDLC playbook".